A reviewing attorney can trace a draft AI policy back to its origins through four details logged for each document used: name, URL, access date and what was taken from it. They are collected in a "Sources" block placed at the top of the output. When no web search could be run, a warning goes in the reviewer note that the draft rests on training knowledge alone and should be checked against current versions of the cited material before adoption. The skill requiring both is policy-starter, in the ai-governance-legal plugin of Anthropic's claude-for-legal repository.